With async tools, a Claude Managed Agents agent is not held up by a tool call in progress. Two things stay possible while its tool calls run: the agent can continue its work, and it can answer messages that you send. The Messages API lists a separate feature that is also called async tools, in which you answer a slow tool call right away and send the tool's result when it is ready.